**Q: Our IT group pushed Claude Desktop policies to every laptop last year. I'm about to enable the extension allowlist in the app. Which one wins?**

The machine policies win. Enterprise policy controls configured at the user-machine level override the in-app desktop extension allowlist, the list of approved extensions that Owners and Primary Owners manage on Team and Enterprise plans. Ask IT to check two settings: `isDesktopExtensionDirectoryEnabled` and `isDesktopExtensionEnabled`. Neither one may be set to "false", because the allowlist can populate the available registry only when both are left that way. If either is "false" in the policy that IT deployed, have it changed so that the allowlist you build in Claude Desktop can fill the registry your users see.